**I ran the investor-update fact-check from the Claude Cookbook and it flagged claims that the answer key lists as supported. Did something break?**

Probably not. In that Claude Code dynamic workflow, skeptic agents try to refute each confirmed verdict, and the pass can come back stricter than the answer key. Outcomes can differ between runs. Claims 3, 9 and 10 tend to draw challenges:

- **Claim 3:** the survey confirms the 12,400 figure, but no document gives a prior baseline for "grew".
- **Claim 9:** the article says the company "recently expanded" into three categories without placing the launches in Q2.
- **Claim 10:** a skeptic may object to calling a six-hour outage "brief".

Confirmed or flagged, the adversarial check is doing its job. An over-strict flag costs a minute of human review, while an under-strict pass costs credibility with investors.